**Hey all, finance wants a report of which Claude API calls went on our customers' bills. Can I rebuild that later from the responses we've stored?**

Responses alone won't tell you. With Linked billing (beta), a billed request that succeeds returns a normal response, and no response says who paid. Record each request in your own logs at the time you send it with `bill_to` set to `"user_profile"`. In Python:

```python
import logging
import anthropic

client = anthropic.Anthropic()
profile = "uprof_01HV9Z"

logging.info("bill_to=user_profile profile=%s", profile)
message = client.beta.messages.create(
    model="claude-opus-5-6",
    max_tokens=1024,
    messages=[{"role": "user", "content": "Hello, Claude"}],
    betas=["user-profiles-billing-2026-10-01"],
    user_profile_id=profile,
    billing_policy={"type": "billing_policy", "bill_to": "user_profile"},
)
```

Any request that sends `billing_policy` needs that beta header.